**Q: How fast do we have to react when Anthropic sends an alert under Enterprise Frontier Safeguards, and are there login requirements?**

The program requirements for Enterprise Frontier Safeguards (EFS, in beta) set two clocks: respond to Anthropic's alerts within 48 hours, and report back within 7 days. For sign-in, your company must use phishing-resistant multi-factor authentication.

The Verification Portal (portal.anthropic.com) can ask you to confirm that your company will meet these before you accept the terms, along with a requirement to separate traffic that depends on whether you chose **Internal use** or **Customer use**. When it's unclear what a requirement covers, raise it with your Anthropic account team or Anthropic support ahead of accepting.